How does a developer confirm, with the eval already in the repository, that stopping history rewrites was worth doing? On Claude API models with preserved thinking, such as Claude Mythos 5.1, editing an earlier turn invalidates every later `thinking` block. The answer is an experiment: fix one set of eval inputs, leave it untouched, and compare three conditions on it, namely today's harness, today's harness with invalidated blocks dropped through `drop_block`, and the corrected harness under that same setting. That A/B/C design is called the three-arm protocol.